Get file metadata shares its inputs with Download file content in the Claude Compliance API: both serve IDs from a message's `files` array and the IDs of `project_file` attachments. Get generated-file metadata pairs in the same way with Download a Claude-generated file, and these two accept every ID found in `generated_files`. A `project_doc` attachment in a Claude Enterprise project has a separate pair, Get project document content for its plain text and Get project document metadata for metadata only.